# Troubleshooting: Claude Code usage is climbing faster than expected

**Symptom.** A Claude Code session has consumed more usage than the work seems to justify.

**First check.** Run `/usage`. On Pro, Max, Ultra, Team, and Enterprise plans it splits your usage by skill, subagent, plugin, and MCP server. It also flags patterns such as long context or frequent prompt cache misses once one of them passes 10% of your usage.

**Cause: long context.** Old conversation keeps counting. If you fixed a bug and then began an unrelated feature in the same session, Claude re-reads the bug discussion on every turn. Do not count on auto-compaction, the automatic summary of session history, to cap this early. By default on most current models it triggers when context nears 400K tokens, and plenty of usage can accumulate first. If part of the history is still needed, compact it yourself and say what to keep:

```text
/compact keep the API changes and the test commands
```

Be aware that on a long session `/compact` is a big request of its own, since it has to read the entire conversation to summarize it. It costs more again once the prompt cache has expired.

**Cause: work running while you are away from the keyboard.** A `/loop`, a goal's check after every turn, and the subagents Claude delegates to all continue sending requests when you are not typing. Keep an eye on which of them are still active.

**Cause: subagents on a bigger model than the job needs.** When a subagent does something simple, such as gathering the files that import a module or checking links in the docs, set `model: haiku` in its definition. Haiku costs a lot less per request. Ask for short summaries in return as well, so that twenty results do not fill your context anyway.